`anthropic-beta: oauth-2025-04-20` is a header that the Python and TypeScript SDKs for the Claude API add when they use an OAuth token or a federation token. The documented curl example calls `/v1/messages` with an OAuth token from the `ant` CLI and sends no OAuth beta header. If a raw HTTP call answers 401, adding this header is worth trying.